`DISABLE_AUTO_COMPACT` set to `1` disables automatic compaction in Claude Code, along with idle compaction. The manual `/compact` command remains available, which makes the variable suitable when you want explicit control over when compaction occurs. It overrides the `autoCompactEnabled` setting, so the variable decides the behavior when the two disagree.

```bash
export DISABLE_AUTO_COMPACT=1
claude
```